A benchmark saving and an everyday saving can be far apart for the same Claude model upgrade. Up to 30% for most work, against 87% per solved task on the SWE-bench Pro subset, describes Claude Sonnet 5 to Claude Sonnet 5.5. For the Opus family the pair is 40% on typical workloads and 78% per solved task on that coding subset, going from Claude Opus 5 to Claude Opus 5.5. The kind of work being run determines how much an upgrade saves.